**Q: I engrave names on pendants and I'm new to all this. With the Variations & Personalization for Etsy plugin, how do buyers tell me what name they want, and can I charge more for it?**

The skill for this is `add-personalization`, part of the Variations & Personalization for Etsy plugin in the Claude marketplace. It sets up personalization, meaning a field on the Etsy listing where the buyer supplies their own details. That field can be a text field, a dropdown or a photo upload, and it comes with clear instructions. An extra price is optional, so you can charge for the engraving or leave it out. The skill is meant for sellers of custom, engraved or printed items, and a text field would suit names.